**I deleted one vault and my webhook handler got a burst of credential events I never asked for. Bug?**

It's expected behavior in Claude Managed Agents (beta). A vault groups an end user's credentials, and an operation on the vault produces events for what it contains. Deleting it emits `vault.deleted` along with one `vault_credential.deleted` per underlying credential. Archiving follows the same pattern: `vault.archived`, plus a `vault_credential.archived` for each credential.

A vault with three credentials therefore yields four events on deletion, one at the vault level and three at the credential level. Your handler should allow for either origin, because `vault_credential.archived` and `vault_credential.deleted` fire when a credential is archived or deleted directly and also when the parent vault is.